**`public_url` under internal-only ingress (Claude Gateway on Cloud Run)**

`public_url` is a setting in `gateway.yaml`, the configuration file that the Claude Gateway Terraform module for Cloud Run reads. When the service uses internal-only ingress, the value stays the service's `run.app` URL, which carries a Google-managed certificate. No load balancer is required, and the operator does not need to supply a certificate. One limit applies: internal ingress by itself does not let corporate on-prem clients reach `run.app`.